An agency account manager looks after several online retailers, each on a different mix of platforms. Before recommending a Claude plugin to her clients, she wants to know exactly what comes in the package and whether their platforms get individual attention.

Windsor.ai for E-commerce, listed in the Claude marketplace, includes eight skills, each aimed at one kind of task or one platform:

- `amazon-seller-central`
- `ecommerce-get-started`
- `ecommerce-insights`
- `ecommerce-manage`
- `google-merchant-center`
- `klaviyo`
- `shopify`
- `woocommerce`

Five are named for a single platform: Amazon Seller Central, Google Merchant Center, Klaviyo, Shopify and WooCommerce. The remaining three span platforms, with `ecommerce-get-started` for setup, `ecommerce-insights` for reporting and `ecommerce-manage` for confirmed changes. For a client on BigCommerce, she should note that none of the eight carries that name, although `ecommerce-get-started` and `ecommerce-insights` both cover it.